The vote on Sofia's Model Context Protocol (MCP) proposal has ended. Some Core Maintainers supported it, some opposed it, and others did not vote, so neither side holds a majority of the whole group. She cannot tell whether she won or lost.

A Specification Enhancement Proposal (SEP) vote has three possible results. The SEP is accepted only when more than half of the Core Maintainers vote in favor. When more than half vote against, it is marked `rejected` and does not proceed in its current form, although the author may revise it based on the feedback and resubmit it. Sofia's SEP reached neither threshold, so it returns to `draft` status, where it can be revised or reviewed later.